Capgemini holds the Global Premier tier in the Claude Service partners directory on claude.com. It describes itself as an AI-powered global business and technology transformation partner. Its listing cites nearly 60 years' heritage and 420,000 team members in 50+ countries, and says that it delivers end-to-end services across strategy, technology, design, engineering and operations.